Before verifying an upgrade of self-hosted Claude Managed Agents on Kubernetes by starting a session, consider how you connect to the server. The server chart and the sandbox chart have both been upgraded at this point, and one step of starting the new release remains for some setups. If your route to the server is a forwarded port, that command has to be restarted: stop and rerun `kubectl port-forward`.